# Questions and answers: the self-hosted Agent Proxy on Google Cloud

Claude Code's self-hosted Agent Proxy takes secret values from entries in its secrets file. Each entry has `material`, the value's source, and `allowed_hosts`, the hosts the secret may reach.

**How is a Secret Manager secret named?** As `gcp-secretmanager:projects/<project>/secrets/<secret>/versions/<version>`. Use a version number or an alias like `latest`. Without a version, the proxy doesn't start.

**What network access is needed?** Outbound port 443 to `secretmanager.googleapis.com`. Private Google Access is enough.

**Who does the proxy read as on a VM?** The VM's attached service account, unless a credential file names another. Give the VM the `cloud-platform` scope and grant the identity Secret Manager Secret Accessor on only those secrets. For `gcp-secretmanager:` material add no other grants, because any process on the VM can act as that identity.

**And in Kubernetes?** Set up Workload Identity so the proxy reads as its Kubernetes service account's identity. Then confirm that, across every cluster sharing the workload identity pool, nothing else can run under that namespace and service account.

**How is a service account key stored as a secret value?** Store the key file on one line, as JSON or base64. Its entry must allow `oauth2.googleapis.com` along with each host that receives the tokens. That includes hosts behind Identity-Aware Proxy (IAP), for which the proxy makes ID tokens from the key.

```yaml
internal-app-key:
  material: gcp-secretmanager:projects/example-project/secrets/app-key/versions/3
  allowed_hosts: [oauth2.googleapis.com, app.example.com]
```